Before each investor update, a startup founder named Lena pastes revenue numbers into slides and redraws the same chart. She can write a little Python and wants to describe the deck in words.

Anthropic's managed `pptx` skill, used in beta through `client.beta.messages.create` with the code execution tool, turns an ordinary description of titles, subtitles and chart data into slides. The Claude Cookbook tutorial "Introduction to Claude Skills" (October 14, 2025) uses this prompt:

```text
Create a simple 2-slide PowerPoint presentation:
Slide 1: Title slide
- Title: "Q3 2025 Results"
- Subtitle: "Acme Corporation"
Slide 2: Revenue Overview
- Title: "Quarterly Revenue"
- Add a simple column chart showing:
- Q1: $12M
- Q2: $13M
- Q3: $14M
Use clean, professional formatting.
```

Two slides and one chart is a deliberate limit that keeps generation time low. Lena can begin at that size and add complexity gradually.